`ant auth login --admin` is a form of the login command in the Anthropic CLI (`ant`). Adding the `--admin` flag makes the login request the `org:admin` scope. The flag was added in version 1.39.0, which was released on 2026-10-07 and listed it among the authentication features.

```
ant auth login --admin
```